A tabletop miniatures shop keeps each commission conversation with Claude in a message thread. Its recovery code deletes a bad reply from a local list and carries on in the same thread, assuming the reply is gone. With structured outputs on models later than Claude 5.5, a reply that misses its schema can stop with `schema_enforcement_failed`, and on message threads that response can stay in the thread.

Recovery therefore means starting a new thread without the failed response and resending in a new create request. Streaming code needs one more branch. If the thread's stream has already sent part of a strict tool call (a call to a tool marked `strict: true`), the stream ends with an `error` event. The shop's handler should expect that event and never run the partial call.